CLAUDE.md in the Anthropic C# SDK repository says that new siblings follow the existing shape, and gives four cases. Aggregators get a `CollectAsync` extension like `SseAggregatorExtensions`. Per-content options use `anthropic:`-prefixed keys, as `WithCacheControl` does. The other two concern Microsoft.Extensions.AI (MEAI): passthroughs use the first form below, and MEAI values go through the second instead of reflection-based serialization.

```csharp
AdditionalProperties[nameof(Tool.X)]
AIJsonUtilities.DefaultOptions.GetTypeInfo(...)
```